`unexpected "iss"` and `unexpected "aud"` are messages that a Claude Desktop bootstrap server (the organization's HTTPS endpoint for per-user configuration) may log while checking an Entra token that is valid. The likely cause is that the Entra app registration's accepted-token-version is still at its default. Two fixes are available. Set the accepted-token-version to `2` in the app registration's Manifest, or change the server so it accepts both the v1 forms (`sts.windows.net` / `api://CLIENT_ID`) and the v2 forms.